Captured message traffic, non-production tests and engineer review all stood between agent-written code and exchange certification when a trading firm first tried having agents build one exchange connection. The agents worked from the exchange's protocol specification and had tools for building the component. They ran inside the firm's own Python framework using Claude Code, on Claude Opus 4.6 at first and Opus 4.7 later. This was the pilot that Optiver carried out in May.